`deleteDevice` is the operation ID in the Zoom Rooms API for deleting a Zoom Room user device. It uses the `DELETE` method on a path with two placeholders, one for the room and one for the device:

```
DELETE https://api.zoom.us/v2/rooms/{roomId}/devices/{deviceId}
```

The Zoom plugin's `rooms.md` reference in anthropics/knowledge-work-plugins lists it as one of two operations under the Zoom Rooms Devices tag.